A Ping Identity SSO/SCIM email mismatch, where the SCIM-provisioned email differs from the one asserted at single sign-on, shows up in Claude Enterprise and Console organizations in four ways. The person may see "Account creation is blocked" after authenticating, because Claude finds no matching provisioned account. They may land on a free personal account if organization creation is not restricted. A "Check which account you're signed in to" mismatch may appear when the SSO callback shows a different email than the one entered. The Claude Code CLI may also report an email mismatch error during authentication. One person can hit more than one of these.